Claude 101 on Claude Academy lets learners work with Claude, Anthropic's AI assistant, directly on the lesson page. This is available from the very first lesson, so learners see what Claude can do while they study it. One condition applies: the learner must be signed in. Without signing in, working with Claude on the page is not available.